**We're about to test an automated update on our own sellers and I'm nervous. How did Adam Ward at Anthropic pilot his Claude Code digest, and what came out of the first week?**

Ward started with one sales team that agreed to be the test group. Sending to 10 people felt less daunting to him in case errors came up, and that group was committed to providing feedback. By the end of the first week, the prompt behind the weekly sales digest held nine content rules, and each one traced back to a piece of feedback from a seller or a manager. Ward summed up the experience with the line "user feedback is the real prompt engineering."